`client.Organization.RBACGroups.Members.Remove` takes a user out of an RBAC (role-based access control) group in the Anthropic Go SDK. It calls DELETE `/v1/organizations/rbac_groups/{rbac_group_id}/members/{user_id}` and returns `*anthropic.DeletedRBACGroupMember`. Its positional string argument is the user ID, followed by an `anthropic.OrganizationRBACGroupMemberRemoveParams` value. This sets it apart from `Members.List` and `Members.Add`, whose string argument is the RBAC group ID.

```go
client.Organization.RBACGroups.Members.Remove(
	ctx context.Context,
	userID string,
	body anthropic.OrganizationRBACGroupMemberRemoveParams,
) (*anthropic.DeletedRBACGroupMember, error)
```